The `<system_warning>` token usage tag is the running update in context awareness, the Claude API feature through which Claude Sonnet 4.5 and Claude Haiku 4.5 track their remaining context window. The API injects it after each tool call:

```xml
<system_warning>Token usage: 35000/200000; 165000 remaining</system_warning>
```

In this example, 35000 of 200000 tokens are used and 165000 are left. The developer never sends this tag, and models other than these two do not receive it.